**I always thought environment variables override code. So `ANTHROPIC_AWS_API_KEY` should beat the `aws_profile` I pass to the Claude Platform on AWS client, right?**

It's the reverse: anything you pass when creating the client outranks the environment, so your named profile wins. With the Python option names, the client checks credentials in this order:

1. `api_key`
2. `aws_access_key` together with `aws_secret_key`
3. `aws_profile`
4. The `ANTHROPIC_AWS_API_KEY` environment variable
5. The default AWS credential provider chain

In your case the client stops at step 3 and signs with AWS SigV4 using that profile. To make the exported key take effect, drop `aws_profile` and any other credential argument. The environment variable does outrank the default provider chain, which is the last resort.